**How long does a compiled schema stay cached on Claude Sonnet 5.5? Do I have to turn it on?**

You don't need to enable anything. For structured outputs on Claude Sonnet 5.5, the Claude API compiles your JSON schema into a grammar and caches that grammar automatically for 24 hours from last use. The clock runs from the most recent use, not from the moment of compilation, so a schema that you send every few hours stays cached. Requests that reuse a cached grammar are much faster than the first one, which waits for compilation. The 24-hour window applies to Claude Mythos Preview and to all models with a version number of 5.5 or lower.